**Q: Most of our agents never specify effort. On a self-hosted Claude Managed Agents server, how do I choose the fallback for a model we added?**

Set `effort_default` in the model's `models.settings` entry. A session whose agent names no effort level uses it. The value must appear in `effort_levels`, the levels that the model accepts, chosen from `low`, `medium`, `high`, `xhigh`, and `max`.

```yaml
models:
  settings:
    acme-sonnet:
      fast_supported: false
      effort_supported: true
      effort_levels: [low, medium, high]
      effort_default: medium
```

With `effort_supported: true`, `effort_levels` is required on a model that has no built-in levels, and `effort_default` is required on a model that has no built-in default. A model in the built-in catalog keeps its own value for either field that you omit.